**Q: My agent runs long conversations on the Claude API, and I'd like to raise or lower effort halfway through. I've been assuming that would cost me my prompt cache. Is that right?**

Not with the per-message effort beta. You add a system message with `output_config.effort` inside `messages`, and the new effort applies to later turns while the prompt cache is preserved. Anthropic announced the beta in the Claude changelog on September 1, 2026, and said at that time that per-message effort works on Claude Fable 5.1, Claude Mythos 5.1, and Claude Opus 5 on the Claude API. Its beta header is `mid-conversation-output-config-2026-07-01`.